**`error.details.error_code` on Update Workspace**

`error.details.error_code` is the path in the response body where the Claude API's beta Update Workspace endpoint (`POST /v1/organizations/workspaces/{workspace_id}`) reports its endpoint-specific error codes. Values such as `approval_required`, `sandbox_egress_restricted` and `workspace_changed_concurrently` appear there. These codes are not the only possible failures, because Update Workspace, like any method of the Claude API, can also return the general HTTP errors.